Ten years of results, five historical (2020A-2024A) and five projected (2025E-2029E), appear in the complete income statement that Anthropic's initiating-coverage skill requires in an initiation report. Every one of the 40-50 line items on the financial model's `Income Statement` tab is carried over, along with all margins and growth rates. In Task 5, the report assembly task of this skill from the anthropics/financial-services repository's equity-research plugin, it is labeled Table 2, Full Income Statement.